**Q: Office Store is disabled here and I have the Claude for PowerPoint manifest XML. Where does it go, and can I try it on my own account first?**

You upload it in the Microsoft 365 Admin Center, and a test on yourself is one of the assignment options. With the file from https://pivot.claude.ai/manifest-powerpoint.xml saved securely:

1. Sign in at admin.microsoft.com and open Settings, Integrated apps.
2. Select "Upload custom apps", choose "Office Add-in", then "I have a manifest file on this device", and upload the manifest.
3. Assign the entire organization, specific users, specific groups, or just yourself for admin testing.
4. Review the settings and select "Deploy".

Claude for PowerPoint can take up to 72 hours to appear for assigned users, who may need to restart PowerPoint.